Three techniques make up the approach to minimizing hallucinations in Claude's outputs on Claude Platform. A hallucination here means a statement in a response that is made up or lacks support. The first technique allows uncertainty, so Claude is permitted to be unsure. The second grounds responses in direct quotes. The third verifies claims with citations. A developer can combine all three in the same application and is not limited to choosing one.